**Q: I'm pretty new to Terraform and just added the `anthropic_skills` data source. What do I actually get for each skill, and can I tell when one was last changed?**

Each skill appears as one entry in the data source's `items` list, and every entry has six read-only attributes: `created_at`, `display_name`, `id`, `latest_version_id`, `source` and `updated_at`. Read-only means that you can refer to these values but do not set them in the data block.

To see when a skill last changed, look at `updated_at`, a string holding an ISO 8601 timestamp of when the skill was last updated. Its counterpart `created_at` is also a string, with an ISO 8601 timestamp of when the skill was created. These attributes belong to the Anthropic Terraform provider (`anthropics/anthropic`), which is in public beta.